**Q: My manager will want to know about the business side, not just the engineering. Does the Augment Code and Anthropic webinar on remote agents touch on that at all?**

It does, under a topic that the webinar calls "economic unlock strategies." That part of "Scaling development with remote agents: Best practices and deep dive with Augment Code" covers two things. The first is parallel agent execution, which means running several agents at the same time. The second is the business impact of adopting remote agents, the cloud-based AI agents that the webinar is about. The webinar is available on demand from Augment Code and Anthropic.